The Managed Agents: Knowledge Wiki quickstart, built with Claude Managed Agents, first distills a document corpus into a wiki and then answers repeated analyst questions from that wiki. The README of Anthropic's claude-quickstarts repository describes two properties of these answers. Every fact carries provenance, and the cost per question is lower than the cost of searching the raw documents.